`workflows.max_live_threads_per_run` and `workflows.max_live_threads` control how many workflow agents work at once on a self-hosted Claude Managed Agents server. The first applies to each new run, and the second covers all of a session's runs. They belong to dynamic workflows (beta), where an agent's script starts many agents. Lowering them shrinks the overrun past a session budget, which arises because each running agent finishes its current model request. Edit them in the settings file, then apply the change.